**How did IG Group get its executives to see what Claude could do?**

The IG Group team built a structured exercise for its leaders that took executives through a complete business analysis workflow. Olga Pirog, who leads IG Group's Data and AI transformation team, said in Anthropic's case study that the activity showed how Claude could help with every step of a strategic project, from brainstorming to presentation. According to Pirog, the executives watched Claude turn a process that took days into one of under two hours, and the hands-on experience expanded their view of what AI could do across the business.